The JFrog plugin for Claude Code is used through ordinary conversation. Once the plugin is installed and authenticated, a user interacts with Claude Code in natural language as usual, and relevant requests are routed through JFrog for action. A prompt from the plugin's listing that illustrates this is "Which MCP am I allowed to install?"